**Finding the right amount of thinking on Claude Sonnet 5.6**

The amount of thinking that an effort level yields on Claude Sonnet 5.6 may differ from what the same level yielded on another model. A migrating developer should therefore run their own tasks at several levels and weigh quality against cost. Code that used to run without thinking begins its tests at `low`:

```json
"output_config": { "effort": "low" }
```

Other code begins at the default, `medium`. The Messages API setting is `output_config.effort`, written `OutputConfig.Effort` in the C# and Go SDKs and `outputConfig.effort` in the Java and PHP SDKs.